# Which changes can a deployed EFS storage stack take?

Use this guide after deploying the CloudFormation stack for an Enterprise Frontier Safeguards (EFS) bucket on Amazon S3. "Test setup" is the Claude Console's check of that deployment, and `RoleDigest` is the 20-character value behind the stack's role names.

**You want review files kept for a different period.** This is the one permitted change. Rerun the deploy command with its `--parameter-overrides` part and add `ReviewExpiryDays=<days>`, from 1 to 9999 (default 2555). Parameters you omit retain their previous values, whatever the file says. Stay at least 8 days above the time to respond to a case, because files expire even mid-review. The new number applies to existing `review-` objects too, so reducing it can expire older files and remove earlier versions.

**You want to adjust a policy, role or bucket setting by hand.** Don't. The bucket configuration, bucket policy, key policy, roles and role policies stay as deployed. Removing a required lifecycle rule or adding an expiry rule fails "Test setup" or a later check.

**`RoleDigest` is wrong and "Test setup" has not passed.** Delete the stack and its unused bucket, then deploy again.

**A deploy stops with an `Fn::Select` error.** The stack name differs from `anthropic-storage-<RoleDigest value>`. Nothing was changed, so use the right value in both the name and the parameter. An existing stack under another name cannot take the file: leave it as it is and contact Anthropic.

**You want a new `BucketName`, `OrganizationId` or `UserProfileId` after "Test setup" passed.** Any of these changes severs Anthropic's access to that bucket.

**You intend to end Anthropic's access.** Read "Stop using your bucket" in Anthropic's documentation, then delete the stack. The bucket, its policy, its lifecycle rules and the KMS key remain, as does retained data until you delete it.